The `isSupport` options of `ZoomMtg.init()` are boolean feature toggles in Client View, the full-page integration of the Zoom Meeting SDK for Web. `isSupportChat` enables chat, `isSupportCC` enables closed captions, `isSupportBreakout` enables breakout rooms, `isSupportPolling` enables polling, and `isSupportQA` enables Q&A for webinars. Each of the five has a default value of true.

```javascript
ZoomMtg.init({
  leaveUrl: string,
  isSupportChat: boolean,      // default: true
  isSupportCC: boolean,        // default: true
  isSupportBreakout: boolean,  // default: true
  isSupportPolling: boolean,   // default: true
  isSupportQA: boolean,        // default: true
});
```